**Whose credential the Claude Tag HubSpot connector uses**

The HubSpot connector in Claude Tag authenticates with a credential that belongs to Claude. It does not borrow the credential of a person, such as the member who mentions `@Claude` in a channel. That credential is a token from a private app created in HubSpot, and an admin enters it in the connect form field named "Claude's private app token".